**Q: Zoom Video SDK, Windows. Breakout room user updates and messages from the main room: which callbacks?**

Both are methods of `IZoomVideoSDKDelegate`, in its group of subsession events (subsession is the SDK's term for a breakout room). When a subsession's users are updated, the SDK calls `onSubSessionUsersUpdate` and passes an `ISubSessionKit*`. When a broadcast message is received from the main session, it calls `onBroadcastMessageFromMainSession`, which takes two `const zchar_t*` strings: `sMessage` first and `sUserName` second.

```cpp
void onSubSessionUsersUpdate(ISubSessionKit* pSubSessionKit) override {
    // subsession users were updated
}

void onBroadcastMessageFromMainSession(const zchar_t* sMessage,
                                       const zchar_t* sUserName) override {
    // broadcast message received from the main session
}
```